# Review: a draft Server Card, tried in the MCP Inspector

A teammate drafted a Server Card, the JSON document describing a remote MCP server, for a weather service. It has the expected parts: name, version and one remote, whose URL contains a `{region}` template and which lists its headers, variables and supported protocol versions. The reviewer pasted the JSON into **Import from registry config** in the MCP Inspector web client (2.21.0 or later), which configures a card's remotes just as an import from a card URL does, and commented on the form.

**Region accepts any text.** Declare `choices` and the field under **URL Variables** becomes a select restricted to those values. Add a `default` so it arrives pre-filled.

**The API key is readable.** Mark it `isSecret`. The field under **Headers** is then masked with a reveal toggle, and the preview masks the value as well.

**Add Server is enabled with the key empty.** Set `isRequired`. The label gains a `*`, and the button stays disabled until the field is filled.

**One header must never vary.** Give it a fixed `value`, and the form shows it as read-only text marked "(fixed by the card)".

**A count and an on/off option are plain text boxes.** A `format` of number or boolean produces a number input or a switch, and the Inspector converts the entry to the string form the remote expects.

**The author asked whether the Inspector keeps a copy of the card.** It does not. An imported server is saved as a regular Streamable HTTP or SSE entry with its URL and headers. Only the card's origin is retained, in the catalog's `serverCard` field, so the card can be located later.